`fallbacks` and the client-side fallback middleware are mutually exclusive on a single Claude request. The first is a request parameter; the second is beta SDK middleware that retries a refused request on models the developer lists. Since both perform the same job, the SDK rejects the combination with an error stating that `fallbacks` isn't supported with the middleware. That error is raised before sending, so the request never leaves the SDK.